**The closing date for standalone Claude Design**

A product designer named Ines keeps her mockup work at claude.ai/design and also uses Claude Code. While planning her next few months, she hears from a colleague that the standalone site is going away, and she wants to know the deadline and where it is announced.

Claude Code 2.1.302 put the answer in two slash commands. That release added a notice to `/design-sync` and to `/design-login` saying that standalone Claude Design (claude.ai/design) closes by December 14, 2026. Ines can see the notice in either command on that version:

```
/design-sync
/design-login
```

The wording is "closes by December 14, 2026", which makes that date the latest point for the closure. Ines should plan around the standalone product closing on or before December 14, 2026.